**Rolling the database back without setting halted agents loose**

Loading last night's backup could leave an agent you halted this morning free to work again. That happens on self-hosted Claude Managed Agents because a database restore discards every pause, forced stop, archive, and delete newer than the backup. The safeguard is ordering. No sandbox may start until an administrator has repeated those actions, and the administrator repeats them with only the servers running on the restored data. This staged restart is how a pause is kept through a restore.